An operations manager at a small wealth firm is deciding which systems to connect, and he wants to know how a fund row gets a readable label when one platform supplies only an internal code.

The alts-brief skill, part of Anthropic's Claude for Financial Advisors plugin, gives two paths for a position that iCapital identifies only by its internal product id. If Addepar is connected, Claude is to use the fund name, strategy and vintage year that Addepar returns and attribute those details to Addepar. If Addepar is not connected, Claude labels the row with the identifier it was given, says the name isn't available, and offers to take it from the advisor or from an uploaded statement. Neither path involves guessing, because the skill considers a wrong fund name on a meeting document worse than a missing one.